The proposal-builder skill belongs to Anthropic's Small Business plugin, published in the anthropics/knowledge-work-plugins repository on GitHub. Its discovery extraction reference, `discovery_extraction.md`, covers discovery, meaning whatever a business owner has gathered about a customer's job before a proposal is written. The reference says this material arrives in whatever form the owner could capture between jobs. Call transcripts, voice memos, photos, drawings and RFPs (requests for proposals) each count as "a normal input, not a degraded one."